Lucía, a nurse educator, uses her clinic's Claude Enterprise account in four ways. She types questions, speaks aloud when her hands are busy, has Claude look things up online, and asks for deeper investigations of a topic. She wants to know which of these habits fall under the HIPAA agreement her clinic accepted.

The four features are Chat, Voice, Web Search, and Research. In Claude Enterprise, all four are covered as Eligible Services under Anthropic's Business Associate Agreement (BAA), specifically under versions of the BAA accepted after December 2, 2025 (12/2/25).

That date is the detail to verify. Lucía can ask the organization's Primary Owner when the clinic accepted its BAA. Coverage also depends on the Primary Owner having activated HIPAA compliance in the organization settings under "Data and privacy," because standard Enterprise plans include no BAA coverage without that action.